Before approving an automated code change, a senior reviewer wants to know whether the agent that wrote it saw how people really use the page or only read the files. For Pendo's Novus, Chief AI Officer Zain Lakhani explained that the agent sees both. Every time it runs on top of a customer's codebase, Pendo gives it MCP tools, which let it talk to the underlying Novus data. In his illustration, an agent looking at the checkout page also knows that the page gets a thousand clicks a day while funnel conversion to order confirmation is only 3%. The agent looks at the click data, the session replays and the funnel metrics, then reviews the code files between those steps to find fixes.